**Our cluster is ready and our Anthropic account team got us the self-hosted Claude Managed Agents archive. What else should I line up? I only have edit rights in one namespace, if that matters.**

It matters. Installing self-hosted Claude Managed Agents on Kubernetes takes cluster-admin rights or the equivalent, because the install creates namespaces, Roles and a ClusterRoleBinding.

Beyond permissions, prepare these:

- **Database:** PostgreSQL 16 or later that the cluster can reach.
- **Registry:** one that the cluster can pull from, since you build the images yourself.
- **Claude API key:** the server uses it for model calls. Using another inference provider is also possible.
- **Local tools:** `helm`, `kubectl`, `docker buildx`, `openssl` and the `ant` CLI on the machine you install from.